**Why a marketplace token helper may wait for user approval**

In Claude Desktop on 3P (third-party deployments), the route by which a plugin marketplace's token helper arrives decides whether the user has to approve it. Coming from an MDM profile, the Enterprise Admin Console or the local configuration file, it applies without approval. Coming from a bootstrap server, a server that returns configuration to the app, it waits for the user, except when machine-scoped device management set the server's address. Administrators can override this default with `trustBootstrapDelivery`. The field under this rule is `credentialHelper` in an `allowedPluginMarketplaces` entry.